**Searching a fast-changing index without overflowing context**

An inventory or ticket index changes constantly, so passages fetched in advance may be stale by the time a user asks. A Claude API application handles this by searching in real time: it defines a custom tool, runs the query when Claude calls it, and returns the hits as `search_result` blocks (citable text with a source and title) within the `tool_result`. If the index yields a long list of matches, the tool should filter down to the most relevant ones to avoid context overflow. This approach is called tool-based search.